**Q: My understanding is that the Clinical Trial Forecast skill can search beyond the trial's own indication, but only for a couple of others. Correct?**

A: Correct. In the `project.json` configuration of the Clinical Trial Forecast skill (Anthropic's anthropics/life-sciences repository), `registry.indications` lists the trial's indication first. Up to 2 others follow, and only if they hold precedent trials that the forecast needs, for example a neighbouring indication where the same drug class ran phase 2 and phase 3. Each entry includes a `ctgov_condition_query`, a ClinicalTrials.gov condition query specific enough that a pull stays in the hundreds. The other parts of an entry are `id`, `name`, `aliases`, `key_endpoint_description`, `key_endpoint_keywords`, `reference_population` and `why`.